Not every file a plant hands over during Claude for Manufacturing setup gets read in full. A header row or first page is all Claude looks at initially, and only a file that routes to a setup step is then read completely. A file that stays unidentifiable is named on the gaps list, the record of what setup still lacks, and gets a one-line question. The `onboarding` skill states this two-pass rule for Step 2, bulk document intake, as "Classify first, deep-read second."